A newly hired account manager at an advertising firm has drafted a long paragraph describing his job and the clients he covers. He plans to paste it into Claude so that the help he gets with renewals fits his own accounts.

His firm has enabled Salesforce in Claude, the Salesforce-built plugin that brings Salesforce data and workflows into Claude, and it includes a setup skill for this purpose. The setup skill runs the first time a user opens the plugin. It learns the user's role and book of business, meaning the accounts that person handles, and personalizes the plugin's sales skills to them. He can turn on the plugin and open it in chat or Claude Cowork (web or desktop). The plugin is in beta on all paid plans for organizations Salesforce approves.